Restoring usage in Claude from the settings means clicking a button with the same label twice. After opening Settings > Usage in Claude on the web, Claude Desktop or Claude Mobile, a person clicks "Reset for free" under Limit resets and then confirms with a second "Reset for free." Doing so irreversibly spends a limit reset, the offer that is given occasionally to eligible plans.